Ingrid, who maintains servers for a shipping firm, doesn't want the software on her proxy VM to change versions by itself. Her first idea is to switch off all of Claude Code's nonessential traffic for the account that runs it.

For the self-hosted Agent Proxy (public beta), which serves self-hosted Claude Code runners, that is the wrong switch. The `CLAUDE_CODE_DISABLE_NONESSENTIAL_TRAFFIC` environment variable stays unset for the `agent-proxy` account, the non-root user with the proxy's dedicated Claude Code install.

Automatic updates are turned off separately, in that account's `~/.claude/settings.json`:

```json
{
  "env": {
    "DISABLE_AUTOUPDATER": "1"
  }
}
```

Ingrid makes the edit in the `agent-proxy` home folder, `/var/lib/agent-proxy` in the Debian and Ubuntu examples, and not in her own settings file.